**What type are a tool call's arguments, so I can write my method signatures?** *First day with Claude Managed Agents in C#.*

Tool call events in the Managed Agents beta give you `ID`, `Name` and `Input`. The approval and execution functions are yours to write, and each takes the name plus the input as an `IReadOnlyDictionary<string, JsonElement>`:

```csharp
bool Approve(string name, IReadOnlyDictionary<string, JsonElement> input) => false; // replace with a prompt or your rule
string RunCustomTool(string name, IReadOnlyDictionary<string, JsonElement> input) => throw new NotImplementedException();
```

An MCP call (`BetaManagedAgentsAgentMcpToolUseEvent`) also carries `McpServerName`, so you can hand `Approve` a name qualified by server:

```csharp
bool allowed = Approve($"{call.McpServerName}/{call.Name}", call.Input);
```

`Approve` should ask a person or apply your rule, deny when nobody is watching, and never allow every paused call.